**Launch logic that lives in a program, not a shell script**

Some teams want the code that starts self-hosted sandboxes for Claude Managed Agents (beta) written in their application's language instead of in a script called by `ant beta:worker poll --on-work`. Python, TypeScript, and Go support this. Polling the queue is handled for you, and claimed sessions arrive one by one, with the session credential in `secret` (`Secret` in Go). You then start a sandbox and forward that credential. In Go the entry point is `environments.NewWorkPoller()`, in TypeScript `new WorkPoller()`, and in Python `work.poller()`.